**Finding the sign-up link after creating a Zoom meeting**

Once a Zoom meeting with registration has been created, the link where attendees register is available in the JSON that the create-meeting call returns. The Zoom plugin's meeting lifecycle example, in the rest-api skill within Anthropic's knowledge-work-plugins repository, passes the meeting object to its `createMeeting` helper, stores the response in a variable called `meeting`, and logs the link from `meeting.registration_url`.

```javascript
const meetingWithRegistration = {
  topic: 'Product Demo',
  type: 2,
  start_time: '2025-03-15T14:00:00Z',
  duration: 60,
  settings: {
    approval_type: 0,
    registration_type: 1,
    meeting_authentication: false
  }
};

const meeting = await createMeeting(accessToken, meetingWithRegistration);
console.log('Registration URL:', meeting.registration_url);
```